A founder building on Claude Managed Agents with Anthropic's guided skill gets a first version running before any upgrade is attempted. Six steps lead there and beyond: the founder is welcomed and interviewed, the launch is staged, v0 (the first version) is launched, side work happens during the run, the result is graded and improved, and the agent is handed over as the founder's own. This "v0 first, upgrades after" sequence is written in `references/interview.md` of the launch-your-agent Claude Code skill.